At a large insurer on Claude Enterprise, the help desk lead fields every staff question, yet each escalation waits on a busy Owner. The company considered making him an Owner just so he could reach Anthropic. Enterprise plans have a narrower tool: support contacts. A Primary Owner or Owner can designate members as support contacts, who can reach human support without holding an Owner role. When a designated contact chats with Fin, Anthropic's AI support bot, he gets the option to wait for a human. By default, Admins and Owners keep their human support access. Other Enterprise members are handled by Fin, and when they need escalation, the Primary Owner, an Owner or a designated support contact reaches out for them.